**A missing cost estimate on the Usage page**

A third-party (3P) deployment of Claude Desktop that sets only `inferenceModelPricing` or `inferenceModelPricingMultiplier` gets no cost estimate on the Usage page under v1.44121.1. Those two keys used to switch the estimate on, but a breaking change on 2026-09-02 reduced them to refining an estimate that is already active. The key that has to be on for the estimate to appear is `inferenceModelPricingEnabled`.